Owen Goh set up two groups through the Claude apps gateway, testers and everyone else, each meant to get a different Claude Code plugin marketplace. The testers kept receiving the general marketplace, and one tester lost access to a shared marketplace that the general group still had.

Both symptoms trace to how gateway policies work. There should be one gateway policy per group, and by default the gateway applies whichever policy matches a user first. Owen's broad policy came earlier and matched the testers too, so he reorders the list until each user hits their own group's policy before any other. The missing marketplace has a different cause: the `extraKnownMarketplaces` maps of separate policies are never merged. Each group's policy must therefore name, in its own `extraKnownMarketplaces` map, every marketplace that the group needs, including shared ones.